**Starting Team, Presentation or Camera mode in a Zoom app**

Removing participants' backgrounds (Team mode) needs the `immersive` view with `person` as the default cutout. Keeping backgrounds (Presentation mode) uses the same view with `rectangle`. Changing only the user's own video stream (Camera mode) needs just the `camera` view. A `view` must always be given, whereas `defaultCutout` is optional and supplies the shape that `drawParticipant()` calls in the context use by default. Per the Zoom plugin's Layers API reference in anthropics/knowledge-work-plugins, these options are passed to `zoomSdk.runRenderingContext()`.

```javascript
await zoomSdk.runRenderingContext({
  view: 'immersive',
  defaultCutout: 'rectangle'
});
```